**`✘ Failed to connect` failure detail in Claude Code**

`✘ Failed to connect` is the status for a Model Context Protocol (MCP) server that Claude Code couldn't reach, and it comes with a failure detail: the HTTP status or error code plus any error text the server returned.

```bash
claude mcp list        # detail appended to the status line
claude mcp get <name>  # detail on an Issue: line
```

The server's detail view in `/mcp` carries the same server-reported text in its `Issue:` row. Credential-like text is redacted, and the expanded server URL, which can carry secrets, is never included.